**I counted six agents in the Chronograph GP plugin for Claude. Is that right, and what are they called?**

Six is right. The Chronograph GP plugin, built for general partner (GP) teams in private capital, includes these agents:

- `chronograph-budget-vs-actuals-variance` compares company actuals to plan.
- `chronograph-fund-quarterly-review-pack` builds a consolidated review pack for a single fund.
- `chronograph-gp-analyst` orchestrates GP portfolio and fund analysis end to end.
- `chronograph-markup-markdown-brief` identifies and ranks valuation changes by holding.
- `chronograph-portfolio-company-one-pager` generates HTML one-pagers and LP (limited partner) quarterly updates.
- `chronograph-tvpi-attribution-by-company` decomposes a fund's total value into per-company contributions.